Workbook content that Claude reads and files that a user attaches travel to Anthropic as part of the conversation. The condition is that the user has signed in with a Claude account and is connected directly to Anthropic. This is the data flow of Claude for Excel, the Excel add-in for Pro, Max, Team, and Enterprise plans. Anthropic's retained messages and attachments remain even after the local chat history in the browser is cleared.